**Two "Thesis" projects, one sidebar**

Amara, a doctoral student, already has a Cowork project called "Thesis", which holds her local folders and instructions for Claude. She now imports another project that is also called "Thesis" and would rather not keep two look-alike entries.

When a project being imported into Cowork has the same name as one of hers, she can choose **Merge into existing**. The imported project's sessions then move into her existing project. If the imported project came with a description, that text goes below her own description, so hers is not replaced.

An exception applies to ready-made projects, which an organization that deploys Claude Desktop with its own model provider can add to a user's list. A ready-made project from the organization keeps its own description.